Fundraise Up for Organizations is a listing in the plugins section of the Claude marketplace, and its page offers an "Add to Claude" option. The listing carries the tagline "Turn your fundraising data into actionable insights, right in your AI chat." Fundraise Up describes the plugin as a connection between an AI assistant and an organization's fundraising data.